**Why did my numbers change, and why can't I get today's activity?**

*I built a little nightly job against the Claude Enterprise user activity endpoint. Asking for today errors out, and figures I saved on Monday were slightly different when I fetched them again on Thursday. Is something broken?*

Both are expected with List User Activity (`GET /v1/organizations/analytics/users`, Claude Enterprise plan, `read:analytics` scope). Its data typically becomes available with a 1-day lag, and the lag varies by query. When you request a date that is too recent, the error names the latest available day, so your job can retry with that date. Figures may also be revised by a few percent over the following days, which accounts for the Monday and Thursday difference. Fetch recent days again if you want to pick up those revisions.